**I deferred my MCP server's tools to save tokens, and now Claude doesn't call them. What did I miss?**

Check whether the request includes the tool search tool. On the Claude API's MCP connector, this setting defers a server's whole toolset:

```text
default_config: {defer_loading: true}
```

Deferred definitions are meant to be loaded on demand through tool search. Anthropic tested this on an earlier Claude model with a public GitHub MCP server. When the toolset was deferred and the request had no tool search tool, not one run called the server's tools.

Deferring is still worth doing: on that same model, it lowered the run cost with accuracy unchanged. Keep the setting and add the tool search tool to the request alongside it.